**Q: As an engineer, I'd expect each new Claude release to mean weeks of re-prompting and retraining for a company like Athena Intelligence. Is that how it goes?**

Not for Athena. According to Anthropic's case study, Athena Intelligence built on Claude's API with no model-specific integration code, so a new model version is a config update in three steps: validate against the test suite, update the model pointer, deploy. When Claude Sonnet 4.6 launched, it was live on Athena within 30 minutes, with no retraining, re-prompting or downtime. CEO Brendon Geils explained why: "That's only possible because Claude's out-of-the-box instruction-following is strong enough that we've never needed brittle fine-tuned layers on top of it."